The analytics lead at a mobile game studio has seen reports that confused players with accounts, misread in-house jargon and counted test users. She wants to know whether the skill Claude is generating for her warehouse gets reviewed for those gaps.

It does, under the Quality Checklist of the data-context-extractor skill, part of the data plugin in Anthropic's anthropics/knowledge-work-plugins repository. The checklist tells Claude to verify these items before delivering a generated skill:

```
- [ ] Entity disambiguation section is clear
- [ ] Key terminology is defined
- [ ] Standard filters/exclusions are documented
```

Entity disambiguation means spelling out what people at the company mean by words like "user" or "customer" and whether different types exist. Standard filters and exclusions are the things that should always be filtered out of queries, such as test data, fraud or internal users.